A DevOps engineer has a Claude Code hook that should fire only when Claude tails a log. For the Bash tool he filters it with an `if` condition, a pattern that limits which tool calls run the hook:

```
Bash(tail *)
```

Claude also runs shell commands through the Monitor tool, and for those he has been letting the hook run on every call and parsing the command inside his script.

He can drop that parsing. Claude Code 2.1.314 (October 30, 2026) changed hook `if` conditions so that a Monitor pattern matches the Monitor tool's shell commands the same way a Bash pattern matches Bash's. The condition he needs is:

```
Monitor(tail *)
```

On 2.1.314 or later, this matches Monitor commands that begin with `tail`, just as `Bash(tail *)` does for the Bash tool.